**I'm poking at the Small Business plugin's contract-review skill. I assumed it lists pending DocuSign contracts by filtering on a status called "pending". Is that right?**

No, the skill uses different status values. In Anthropic's Small Business plugin (anthropics/knowledge-work-plugins), the contract-review skill has Claude call the DocuSign MCP tool `getEnvelopes` with a status of `sent` or `delivered`. The skill's `docusign-fetch.md` reference describes these as the statuses for envelopes awaiting recipient action. The call looks like this:

```
Tool: getEnvelopes
Params: { status: "sent" }  // or "delivered"
```

Passing `{ status: "delivered" }` in place of `{ status: "sent" }` lists the envelopes in the other of the two statuses.